**What keeps a Claude Tag session active**

Every Monday, Yuki opens an old Slack thread where Claude helped plan a product launch, assuming that a weekly look keeps the conversation from expiring.

Her company uses the Enterprise plan's **Retention period for Claude Tag sessions**, which deletes sessions (Claude's work in a Slack thread, channel, or direct message) after a set number of days without activity. Viewing a session in Slack doesn't count as activity. What counts is a message, reaction, edit, or button click that reaches Claude, or work Claude does in the session. Yuki would need to do one of those things, such as send Claude a message in the thread.

One exception matters for long tasks. A separate session that Claude starts for part of a task counts only its own activity, so it can be deleted while its thread is still in use.